**Is editing the allowed hostnames enough, or is there a second step? We run self-hosted Claude Managed Agents on Compose for testing and on Kubernetes for everything else.**

There is a second step on both. The server's `egress.allowed_hostnames` setting lists the hosts that the egress gateway connects to, and after you add one you have to apply the change.

In the Docker Compose stack, where the list is `CMA_EGRESS__ALLOWED_HOSTNAMES` in `.env`, run:

```bash
docker compose up -d
```

On Kubernetes, where the list sits under `server.config.egress.allowed_hostnames` in `cma-server-values.yaml`, follow the deployment's procedure for applying a change to the settings file. This comes up whenever a new environment variable credential needs a new host, since the server refuses a credential whose hosts aren't on its list.